**The scope of feature helpers in the Zoom Video SDK for Linux**

Feature helpers in the Zoom Video SDK for Linux are the objects, such as `IZoomVideoSDKAudioHelper` and `IZoomVideoSDKVideoHelper`, that an app obtains from the `IZoomVideoSDK` singleton. Their reach is limited to the local user. The Zoom plugin's video-sdk skill puts it this way: "Feature helpers control YOUR streams and actions. They do NOT control other users' streams."